**New to this, so bear with me. My Claude Platform MCP tunnel has a token and a certificate. Which container uses which, and will any certificate do?**

Each of the two containers in the tunnel stack relies on one credential at runtime. The tunnel token is for cloudflared, the connector, and authenticates its outbound connection. The server certificate is for the proxy, the routing component, which presents it during the inner TLS handshake with Anthropic's back end.

An arbitrary certificate won't do. It must be signed by a certificate authority (CA) that is registered on the tunnel, so registering the CA is part of provisioning alongside obtaining the token. MCP tunnels on Claude Platform are in research preview.